Step 2 of `ai-tool-handoff`, a skill in the corporate-legal plugin of Anthropic's `claude-for-legal` repository, depends on who the practice-level `CLAUDE.md` names as the loader for Luminance or Kira. If it is Claude, Claude generates load instructions. If it is someone else, Claude generates a request from this template, where VDR means virtual data room and CoC means change of control:

```markdown
## [Tool] Load Request — [Deal code] — [Category]

**Documents:** [N] docs from VDR folder [path]
**Load to:** [Tool workspace/matter]
**Extraction targets:**
- Change of control / assignment
- Exclusivity
- [etc. per `~/.claude/plugins/config/claude-for-legal/corporate-legal/CLAUDE.md`]

**Filter output:** Flag only where extraction target is present — no need for "no CoC clause found" for every doc.

**Return by:** [date]
```